**Turning context usage into ten blocks in Claude Code's status line**

One solid `█` block for each full 10% of context used, with `░` filling out ten characters, makes a compact usage gauge: 47% gives four solid blocks and six light ones. Claude Code's multi-line status line example draws this in the bottom bar that displays a script's output. The percentage is cut to a whole number, defaults to 0 when null, and comes from `context_window.used_percentage` in the JSON on stdin. Python writes the bar as `'█' * filled + '░' * (10 - filled)`, and Node.js does this:

```javascript
const pct = Math.floor(data.context_window?.used_percentage || 0);
const filled = Math.floor(pct / 10);
const bar = '█'.repeat(filled) + '░'.repeat(10 - filled);
```